**Auto mode classifier in Claude Code: can I choose its model?**

Yes, from Claude Code v2.1.302 onward. `CLAUDE_CODE_AUTO_MODE_MODEL` is the environment variable that sets the model for the classifier requests Claude Code sends while in auto mode. Give it a full model ID, for example `claude-sonnet-4-6`:

```bash
export CLAUDE_CODE_AUTO_MODE_MODEL="claude-sonnet-4-6"
claude
```

To keep it across sessions, place the same name and value under the `env` key in `~/.claude/settings.json`. Don't treat the setting as a guarantee, because there are cases in which Claude Code ignores it.